Inspecting request bodies from a self-hosted Claude Managed Agents server that uses Claude Models on Google Cloud (Google managed), you won't find the `cma-server` label or a custom replacement for it. The same absence is normal with Amazon Bedrock, and with a model gateway whose request format isn't the one the Claude API uses. On these routes the server always omits `metadata.user_id`, the field where that value would otherwise appear.